A QA engineer at a furniture e-commerce company is building a test matrix for the service that vets staff attachments to Claude. She needs an expected result for each row.

The service receives file checks, which are in beta for Claude Enterprise organizations (some excluded) and send upload details to the company's AI security server. These rows should produce a check, including in Claude Desktop and the mobile apps:

* a file attached in a chat, including one in the unified Claude experience
* a file attached in a project
* a file attached from a connector and stored as a file, such as a product image

Other rows can't assume one. A plain text or code file that the app reads itself is an exception. The new version of projects isn't checked, or isn't always checked. Any upload not listed as covered might go unchecked.